**Decision guide: matching a need to a November 2026 Claude Code feature**

Each entry starts from a goal and names the Claude Code version that introduced the relevant feature.

**Your Claude API application feels slow, and you have an eval to test against.** Use `/claude-api latency-optimize`, which shipped in 2.1.319 (November 6, 2026). The command identifies where the code keeps people waiting and tests faster settings against that eval.

**You want Claude Code to stop fetching feature flags but keep telemetry.** Choose the `CLAUDE_CODE_DISABLE_FEATURE_FLAGS` environment variable from 2.1.319. Expect every flag to use its built-in default afterward. The same release changed auto mode when feature flags are off, so calls the server can't check are asked about or denied unless `CLAUDE_CODE_AUTO_MODE_SERVER=0` keeps the built-in classifier. Bedrock, Vertex and Foundry were not affected by that change.

**You need a `/loop` in a cloud session to keep going.** A timer there ends when its container stops. Version 2.1.319 added that caution to the `/loop` confirmation in cloud sessions, along with an offer of a loop that survives. Accept the offer when the loop must outlast the container.

**You want an older model for a session.** Open `/model` and go to the bottom. Version 2.1.321 (November 9, 2026) placed "More models" last as a row without a number, and older models expand beneath it while the rest stay numbered as before.

**You administer Claude Tag's model defaults.** Start at the Models admin page. Version 2.1.319 added a Claude Tag row there that links to where the defaults are managed. It applies to Enterprise organizations with Claude Tag connected.